The project and the workspace ID both go in the URL path when a caller lists a Managed Agents session's resources through Google Cloud. `$ANTHROPIC_GOOGLE_CLOUD_PROJECT` follows `projects/`, and `$ANTHROPIC_GOOGLE_CLOUD_WORKSPACE_ID` follows `workspaces/`, as the full address shows:

```
https://claude.googleapis.com/v1/projects/$ANTHROPIC_GOOGLE_CLOUD_PROJECT/locations/global/workspaces/$ANTHROPIC_GOOGLE_CLOUD_WORKSPACE_ID/invoke/v1/sessions/$SESSION_ID/resources
```

This is the address of the beta List Session Resources endpoint on Google Cloud (Anthropic managed).